**Reference Entries: Claude for Teachers, Claude for Education, and Claude for Nonprofits**

Anthropic has three similarly named offerings for schools, universities and nonprofits. They serve separate audiences.

**Claude for Teachers.** *Audience:* U.S. K-12 schools and districts, meaning those that cover kindergarten through twelfth grade. *Form:* an Enterprise offering. *Price:* free for qualifying organizations through July 30, 2028. *Contents:* premium Claude capabilities such as teaching skills grounded in learning science and a direct connection to academic standards in all 50 states.

**Claude for Education.** *Audience:* higher education institutions. *Form:* a version of Claude tailored for them. *Contents at launch:* Learning mode and new programs for students. *Launch campuses:* Northeastern University, the London School of Economics and Political Science, and Champlain College, each with campus-wide access.

**Claude for Nonprofits plugin.** *Audience:* every verified nonprofit organization. *Form:* a plugin that adds new skills. *Work covered:* the operational load that stretches small teams, across fundraising, marketing, and hiring.

**Telling them apart.** The level of schooling separates the first two, so a U.S. school district looks to Claude for Teachers and a university looks to Claude for Education. Geography differs as well: Claude for Teachers is described for U.S. schools and districts, while the launch campuses of Claude for Education included the London School of Economics and Political Science. The eligibility wording also varies. Free use of Claude for Teachers is for "qualifying organizations," and the Claude for Nonprofits plugin is for a "verified nonprofit organization." The July 30, 2028 date belongs to Claude for Teachers.